An upload form on a screenplay-analysis site shows a word limit, since writers think in words and not in tokens. The developer set it for Claude Haiku 4.5 and plans to multiply it by five after moving to a model with a 1M-token window.

The first step is sound: the 200K-token context window of Claude Haiku 4.5 holds roughly 150k words. The multiplication is not, because words per token depend on the tokenizer, the scheme that splits text into tokens. Models before Claude Opus 4.7 fit about 750k words in 1M tokens. The current tokenizer, introduced with Claude Opus 4.7, fits roughly 555k words, or 2.5M Unicode characters, in the same 1M tokens.

For a model on the current tokenizer, the form's new limit should start from about 555k words. All of these figures are approximate.